Anthropic's "Payments, account numbers, and financial records" block is guidance placed in a Claude agent's system prompt, and it does not enforce anything. Because of that limit, a person should approve each call to any tool that can move money. On Claude Managed Agents, the relevant guidance is titled "Approve risky actions." The block can also change how Claude handles ordinary work, so run it against your own tasks to see its effect.